**Which headers do I have to add by hand when scripting customer-owned storage from Go?**

*I'm registering buckets for Enterprise Frontier Safeguards through the Admin API. Do I set the version and beta headers myself?*

For the External Storage calls, no. Enterprise Frontier Safeguards (EFS) is in beta, and an External Storage is Anthropic's record of your bucket. The Go SDK attaches your credential and the `anthropic-version` header to customer-owned storage Admin API requests, and on External Storage requests it adds `anthropic-beta: efs-2026-10-01` as well. The Java, PHP, Ruby and Rust SDKs behave the same way. That automatic beta header doesn't extend to workspace requests that set `inference_data_privacy`, where you supply `efs-2026-10-01` yourself.